**When I copy a C# Anthropic client with `WithOptions` and return brand-new `ClientOptions`, do I lose my key and base URL?**

No. In the Anthropic C# SDK v13 (API version `2026-10-21`), if your modifier passes no credential, the copy retains the original client's credential, `BaseUrl` and `ExtraHeaders`, even when the modifier hands back new `ClientOptions`. If the modifier does pass a credential, it replaces the one the client had, whichever kind that was. A client built with an API key can be copied with `AuthToken = token` alone, and the `ApiKey = null` that used to sit beside it is unnecessary. Cloud platform clients are an exception: their releases that depend on v13 ignore an `ApiKey` or `AuthToken` set through `WithOptions`.